**The "name is empty" message when renaming a Claude Code session**

Seeing `That name is empty once invisible characters are removed. Usage: /rename <name>` means nothing was left of your session name after Claude Code processed it. The processing belongs to the `/rename` command, which turns a name's control characters, and most of its invisible characters, into spaces. The same command also limits a session name to 200 characters.